**Q: Porting our Linked billing calls off the SDK. Which pieces make the customer the payer?**

A Claude API request under Linked billing (beta) needs three pieces, sent as your operator service account:

1. The `anthropic-user-profile-id` header, naming the user profile that holds the customer's connection, which is the link created when they approved your app.
2. The `user-profiles-billing-2026-10-01` beta header.
3. `billing_policy` in the request body:

```json
"billing_policy": {"type": "billing_policy", "bill_to": "user_profile"}
```

With these in place there are two outcomes: the Claude API charges the customer, or it refuses the request. It never falls back to charging you. Take care with the first header during the port, because the profile of another linked customer bills that other customer's organization without any error.